The Intercom plugin, listed in the Claude marketplace, is an Intercom integration for Claude Code. It connects a user's Intercom workspace to Claude Code so that customer support data is available in real time from the terminal. With the plugin installed, a user can search conversations, analyze support patterns, look up contacts and companies, generate customer profiles and install the Intercom Messenger, which is Intercom's chat widget for apps.